**Running a Claude Code hook for one kind of session start**

A Claude Code session can begin in several ways, and a `SessionStart` hook can target one of them through its matcher. Returning to earlier work with `--resume`, `--continue`, or `/resume` matches `resume`. Running `/clear` matches `clear`. Compaction, whether automatic or manual, matches `compact`. A session that branches off an existing one matches `fork`, while an ordinary new session matches `startup`.